Seven practices cover both writing an escalation and seeing it through. Four concern the request itself: impact is quantified, bugs come with reproduction steps, the ask is stated clearly, and a deadline is set and communicated. The other three are that support keeps owning the customer relationship, checks in proactively, and documents everything. This list closes the customer-escalation skill of the customer-support plugin in Anthropic's knowledge-work-plugins repository.